Asking for a reply with no thinking (Claude's internal reasoning) works on Claude Opus 5 as long as effort, the Claude API's cost-quality parameter, stays at `high` or below. Raising effort to `xhigh` or `max` turns the same request into a 400 error. On Claude Opus 5.5, Claude Sonnet 5.6 and Claude Opus 5.6, no effort level makes it valid: each one gives a 400, and a lower `Effort` is the alternative. Go code on the Anthropic SDK expresses the request through the `OfDisabled` variant:

```go
off := anthropic.ThinkingConfigParamUnion{OfDisabled: &anthropic.ThinkingConfigDisabledParam{}}
```